A media group registered 27 alert URLs with Anthropic, one for each of its publication teams. An inventory script written with raw HTTP reports only 20, and the operations manager fears that seven were deleted.

The script read one page. Listing organization webhook endpoints (beta on the Claude API) returns up to 20 by default. The `limit` parameter raises that to as many as 100:

```
GET /v1/organizations/webhooks?limit=100
anthropic-beta: webhooks-2026-10-07
```

Alternatively, the script can page through results. When `has_more` is `true`, take `last_id` from the response and send it as `after_id` in the next request, repeating until `has_more` is `false`.

An organization with no endpoints gets an empty list, which the script should handle as a normal result:

```json
{
  "data": [],
  "has_more": false
}
```